`auto`, `any`, `tool` and `none` are the four types of `tool_choice`, the Claude API parameter that controls tool use.

| Value | Effect |
| --- | --- |
| `{"type": "auto"}` | Default: Claude decides whether to use tools |
| `{"type": "any"}` | At least one tool must be used |
| `{"type": "tool", "name": "..."}` | The named tool must be used |
| `{"type": "none"}` | Claude cannot use tools |

The two middle rows return a 400 on Claude Fable 5.1 and 5.2, Claude Mythos 5.1 and 5.2, Claude Opus 5.5 and 5.6, and Claude Sonnet 5.5 and 5.6.